"What do I actually have to give it?" asks a developer who is connecting an automated statement check to his firm's quarterly reporting process. He needs to know which materials the check works from.

The nav-tieout skill, in the statement-auditor plugin of Anthropic's anthropics/financial-services repository, takes two inputs. One is a generated LP statement, the document prepared for a limited partner in the fund. The other is the period's NAV pack, the fund's net asset value figures, which Claude reaches via the nav MCP, a data connector. Given both, the skill tells Claude to recompute the LP's capital account independently and then compare the result with the statement line by line. For the developer, this means supplying the statement, making the nav MCP available, and confirming that the NAV pack covers the statement's period.